**Glossary: terms on a Claude API bill when thinking is on**

**Thinking.** The reasoning that Claude works through before it answers. The feature is stable on the Claude API, Amazon Bedrock, Amazon Bedrock (bedrock-runtime), Claude Platform on AWS, Microsoft Foundry, and both the Anthropic managed and Google managed forms of Claude Models on Google Cloud. It is eligible for zero data retention (ZDR), though restrictions apply to Covered Models.

**Thinking rate.** None exists. New thinking is charged at the model's output token price, and thinking blocks that earlier turns leave in the context are charged at its input token price.

**Summary.** A condensed account of the thinking. Writing it is free; the charge is for the full thinking that it condenses.

**`display`.** The setting that controls how much of the thinking a response shows. All of its values lead to an identical bill, so concealing the text saves nothing.

**`usage.output_tokens`.** The billed output count for a response. It runs higher than the text that a reader can see, because the complete thinking is inside it.

**Progress updates.** These are counted in `output_tokens` at their full length. They sit outside `usage.output_tokens_details.thinking_tokens`, the field that reports how much of the output went to thinking.

**`usage.iterations`.** The place where other model calls are reported: compaction summaries, advisor calls, and attempts that came before a server-side fallback. Neither `output_tokens` nor `thinking_tokens` includes them, and an entry there has no thinking count.

**Thinking system prompt.** A system prompt that the Claude API itself adds to support thinking, present while thinking is active.